**The debug log isn't telling me why my hook's matcher isn't picking things up. Any way to get more detail out of Claude Code?**

Turn up the log level. Setting `CLAUDE_CODE_DEBUG_LOG_LEVEL=verbose` makes Claude Code write finer-grained hook matching information, including extra lines for hook matcher counts and query matching. A matcher is the part of the hook configuration, such as `"matcher": "Write"`, that determines whether a hook runs when its event fires.

In a bash shell you could start the session like this:

```bash
CLAUDE_CODE_DEBUG_LOG_LEVEL=verbose claude --debug
```

Read the extra lines in the debug log at `~/.claude/debug/<session-id>.txt`, because `--debug` doesn't print to the terminal. You can also use `claude --debug-file <path>` to send the log to a location you pick.